The owner of a construction supply business in Taichung is thinking about bidding for public contracts and also about renting a larger warehouse. He wants to see who won past government work and what the property market records show. Twinkle Hub, an open data service in the Claude marketplace, covers both subjects for Taiwan. It holds procurement tenders and awards since 2015, so he can look at calls for bids and at their outcomes from that year onward. A contract from before 2015 falls outside that stated range. For property, Twinkle Hub covers three Taiwan registries: real-estate transactions, pre-sales and rentals. The rental registry is the one that matches his leasing question, while the transaction registry would matter if he considered buying.